**Q: In the Zoom plugin's embedded-meeting example, am I right that the signature comes from a server call rather than being generated in the browser?**

Correct. The example in the "Custom Meeting UI (Web)" guide of the partner-built Zoom plugin (anthropics/knowledge-work-plugins) POSTs the JSON `{ meetingNumber, role: 0 }` to a backend `/api/signature` endpoint:

```javascript
const res = await fetch('/api/signature', {
  method: 'POST',
  headers: { 'Content-Type': 'application/json' },
  body: JSON.stringify({ meetingNumber, role: 0 }),
});

if (!res.ok) {
  throw new Error(`signature_fetch_failed:${res.status}`);
}

const { signature, sdkKey } = await res.json();
```

When the response is not OK, the code throws an error whose message is `signature_fetch_failed:` followed by the status code. Otherwise it reads `signature` and `sdkKey` from the JSON response, and both values are later passed to `client.join` for Zoom Meeting SDK Component View.